The Vibe.co connection for Claude reports on the performance of streaming TV ad campaigns run on the Vibe.co platform. Claude can show spend, reach, completion rate, conversions and ROAS (return on ad spend). Each of these can be broken down by campaign, channel, creative, geography or device. Vibe.co's Claude marketplace listing adds that an advertiser can use the connection to spot what changed and act quickly.